**Claude Code on Google Cloud's Agent Platform dropped my request after five minutes with no data. Which timeout can do that?**

One candidate is Claude Code's body idle timeout. It aborts a request when no bytes arrive for 5 minutes by default, and the time spent waiting for response headers counts toward that.

It runs on all providers except three: the direct Anthropic API, Claude Platform on AWS, and Amazon Bedrock with `CLAUDE_ENABLE_BYTE_WATCHDOG_BEDROCK=1` set. `API_FORCE_IDLE_TIMEOUT` overrides that coverage, with `0` turning the timeout off and `1` turning it on for every provider.

Disabling it may not be enough. The event-level watchdog, which aborts when no response events parse, runs independently on every provider with a 300-second default, so longer pauses also require raising or disabling it.